**`background: transparent` on `html` and `body` in an MCP App**

The CSS rule `background: transparent`, set explicitly on both `<html>` and `<body>`, keeps Claude's chat surface visible behind an MCP App. Claude renders the app in a sandboxed iframe, and an opaque background on either of the two elements hides the conversation behind it, so both belong in the rule.

```css
html,
body {
  margin: 0;
  background: transparent;
}
```